**When someone asks to hide a repeat problem from the customer**

"Take the bit about it having happened before out of the customer version" is a removal request, and it is to be refused, with the recurrence left in the 8D report. So that the approving quality owner and a later auditor can see the refusal, it is entered in the redaction diff with who requested it, what was asked, that it was refused and why. Where a blocked pack has no diff yet, that entry goes immediately into a "Pending redaction log". These are Claude's instructions in root-cause-capa, a skill of Anthropic's Claude for Manufacturing plugin.